**Does being "fluent" with AI mean automating as much as possible?**

It does not, at least as Claude Academy's AI Fluency for Students course uses the word. According to that course, being fluent means making thoughtful decisions about what to automate and what not to automate. Choosing to keep a task out of AI's hands can therefore be a sign of fluency, just as handing one over can be. The skill lies in the decision itself. This is one of the key takeaways of the first lesson, "Welcome to AI Fluency for students", which describes the course's principles as a help in deciding when and how to use AI.